The pricing-promotions skill is one of the merchant agent's skills in Anthropic's anthropics/commerce-agents repository, stored at `merchant-agent/skills/pricing-promotions/SKILL.md`. It covers price changes within the store's guardrails, rate recommendations drawn from demand or sell-through pace, and promotions with scope, depth and dates. Markdowns for stock or capacity that is not selling also fall to it, as does the margin preview before staging. Its description names two jobs it is not needed for: explaining why revenue moved and writing promotional copy.